**Q: Is Claude Platform OAuth a custom protocol, or can I lean on what I already know about OAuth?**

Your existing knowledge carries over. Claude Platform OAuth, currently in beta, follows OAuth 2.0 as defined in RFC 6749 in three places: the authorization code flow, the token endpoint, and error responses. The token endpoint is `https://auth.claude.com/v1/oauth/token`, and errors returned on your redirect URI arrive as `error`, `error_description`, `state`, and `iss` query parameters. Those redirect errors are the standard RFC 6749 ones, such as `access_denied` and `server_error`, with one exception: `user_profile_already_linked` is not part of that standard. As a Beta Service, its endpoints, parameters, and behavior can change during the beta.